The training coordinator of an accounting firm has budget for one workshop. She wants to learn whether colleagues use Claude mostly in spreadsheets, email, slide decks or documents, so that she can teach where adoption is lowest.

The Claude API's List User Activity endpoint (`GET /v1/organizations/analytics/users`) returns `office_metrics`, which is Office Agent activity for each user broken out by Office product. In the example response it has four objects: `excel`, `outlook`, `powerpoint` and `word`. All four contain the same six fields:

- `connectors_used_count`
- `distinct_connectors_used_count`
- `distinct_session_count`
- `distinct_skills_used_count`
- `message_count`
- `skills_used_count`

Because the shape repeats, she can compare `office_metrics.excel.message_count` with `office_metrics.powerpoint.message_count`, and do the same for Outlook and Word. Her firm must be on a Claude Enterprise plan, and the API key used for the request needs the `read:analytics` scope.